**One git host, two hostnames**

Suppose Anthropic contacts your git server at an external name, but the runners you deploy for Claude Code cloud sessions can only use an internal name. This is split-horizon DNS, and the self-hosted runner handles it with `--git-host-rewrite <from>=<to>`, which rewrites the repository URL ahead of the clone. Order matters if the host also needs SSH. The hostname substitution happens first, so `--git-ssh-rewrite` sees the already rewritten URL and must list the internal hostname, not the external one. Self-hosted environments are in public beta for Team and Enterprise plans.